The cert-renew CronJob is the daily job in Anthropic's MCP tunnel Helm chart (Claude Platform research preview) that renews the proxy's server certificate as needed. It exists only in programmatic-access installs. With `setup.enabled: false`, the CronJob is absent, the setup component does not run, and the chart makes no API calls. Renewal then falls to the operator, who signs a fresh server certificate with the CA private key `data/ca.key`. Store that key somewhere durable and secure from the day it is generated.